**Creating common areas and handling their activation codes in Zoom Phone**

Generating activation codes for Zoom Phone common areas takes the same granular OAuth scope as adding a new common area, namely `phone:write:common_area:admin` or `phone:write:common_area:master`. Viewing the codes through "List activation codes" calls for a different scope: `phone:read:list_common_area_activation_codes:admin` or `phone:read:list_common_area_activation_codes:master`. These mappings are recorded in `granular-scopes.md`, the OAuth reference file of the partner-built Zoom plugin in the anthropics/knowledge-work-plugins repository.